**Lost-credential cases for connections with a refresh token**

Three lost-credential cases require relinking a Linked billing connection that has a refresh token, in the Claude Platform OAuth beta:

- You no longer have the refresh token.
- The refresh token leaked.
- You lost the response of the code exchange, the step that follows the customer's approval.

Relinking here means unlinking the customer and then having them approve your app again. A connection has a refresh token when the customer approved the `offline_access` scope.